**Q: Surely a run that blows past any limit fails with `thread_limit_error`? Mine says `unknown_error`, so I've ruled limits out.**

Limits are still a candidate. For a dynamic workflow run in Claude Managed Agents (beta), `result.error.type` depends on which limit was crossed:

- `timeout_error`: the run's lifetime passed.
- `thread_limit_error`: the run went over its thread limit.
- `unknown_error`: the run went over one of the server's further limits on a workflow.

`unknown_error` has two other causes as well. The server may have been unable to continue the run, or the session may have terminated on an unrecoverable error. The type alone therefore neither confirms nor excludes a limit. You'll find these values on `workflow_run.status_ended` when `result.type` is `error`.